**I run Claude Code with my API key and everything else works. Why can't I get the Chrome browser features going?**

The API key is the obstacle. Claude Code's integration with the Claude in Chrome extension isn't supported when you authenticate with an API key, and a long-lived token generated by `claude setup-token` isn't supported for it either.

Two account-related things are required. First, you need a direct Anthropic plan: Pro, Max, Ultra, Team, or Enterprise. Second, you have to sign in to Claude Code with the `/login` command:

```text
/login
```

After signing in on one of those plans, and with extension version 1.0.36 or later installed, launch a browser-connected session from your shell:

```bash
claude --chrome
```